Encouragement and small wins draw roughly eight times more engagement from people with chronic illness than negative content does, according to research Marshall Gould did at Oxford. That finding, together with motivational theory's approach of leading people to their own realizations, shapes the prompts at the company he co-founded. The company's semantic analysis found that mood often falls in early sessions, when users aren't just told what they want to hear, before rising over time. The product is Juno, an AI health assistant running on Claude.